An afternoon went into searching API responses for a format marker. The developer, who builds scheduling software for a ferry operator, wanted to know which hashing layout applied to each Anthropic access record and could find no such field. None is served there. With the Access Transparency transparency log (beta) on Claude Platform, neither the Activity Feed (`GET /v1/compliance/activities`) nor the proof endpoints state a leaf's version. The version shows only in the leaf's own bytes, as its first byte, inside an entry bundle from `GET /v1/compliance/transparency_log/tile/entries/{index}`.

Checking a served event works without that lookup. The verifier rebuilds an entry for each eligible version, meaning each version whose fields include every optional field that the event has as a string, and accepts the event if the inclusion proof matches the leaf hash of any of them.